The prompt for a catering company's ordering agent forces one big plan up front, because its developer assumes Claude can deliberate only once, at the start. When a supplier lookup reports that the salmon is unavailable, the plan is already stale.

That assumption is wrong. On Claude Platform, thinking (the work Claude does before it answers) is not confined to the opening of a task. An agent that uses tools can reason between tool calls, as the inventory agent does in Anthropic's example "Build an agent that thinks across tool calls".

The application must send thinking blocks back during the tool loop. Thinking is also not guaranteed at every step: with adaptive thinking, Claude determines for each request whether to think. Claude Fable 5.2 thinks before almost every reply at `high` effort and higher, where effort sets how many tokens Claude spends on the whole response.